A DevOps contractor has already registered an issuer and a service account for his client. He now needs the piece that connects them, and he wants a complete payload to adapt.

That piece is a federation rule, which binds an external OIDC identity to Anthropic. The Claude API creates it at `POST /v1/organizations/federation_rules`, using an OAuth access token with the `org:admin` scope (Admin API keys are not accepted). An example body:

```json
{
  "issuer_id": "fdis_01SDCCSbTxrXDpWc1phhtcfK",
  "match": {
    "claims": {
      "event_name": "push",
      "ref": "refs/heads/main",
      "repository_id": "123456789",
      "repository_owner_id": "987654321"
    }
  },
  "name": "prod-deploy-pipeline",
  "oauth_scope": "workspace:developer",
  "target": {
    "service_account_id": "svac_01SDCCSbTxrXDpWc1phhtcfK",
    "type": "service_account"
  },
  "workspace_id": "wrkspc_01AbCdEfGhJkLmNpQrStUvWx"
}
```

The issuer and service account must already exist in the same organization, or the request fails with 400. The `name` is a slug of lowercase letters, digits and hyphens, and a duplicate returns 409. `workspace_id` is required unless `applies_to_all_workspaces` is true.